**Annotated plan review: what to expect before approving an EFS bucket apply**

Read every plan before applying the Terraform setup for an Enterprise Frontier Safeguards (EFS) bucket on Claude Platform. First confirm where the file came from. If it contains `o-xxxxxxxxxx`, it is the reading copy from Anthropic's documentation and must not be deployed. Use the Claude Console's file unchanged, alone in its directory, with Terraform 1.5 or later and AWS provider 5.x or 6.x. Run `terraform init`, then supply `bucket_name`, `organization_id` and `region`, which have no defaults. Left alone, `transcripts_expiry_days` is 28, `review_expiry_days` is 2555 and `user_profile_id` is empty.

The S3 bucket should show these arguments, where the template version is `2`:

```hcl
bucket              = var.bucket_name
force_destroy       = false
object_lock_enabled = false
tags                = { "anthropic-efs-template-version" = local.template_version }
```

The KMS key should include these:

```hcl
enable_key_rotation      = true
customer_master_key_spec = "SYMMETRIC_DEFAULT"
deletion_window_in_days  = 30
```

Its policy has two statements. One allows `kms:*` to the root of the owning account. The other allows the S3 service `kms:GenerateDataKey`, limited to this account and bucket, so that it can encrypt inventory reports.

A plan that deletes or replaces the key, the bucket, its settings or its policy is refused, including a plain `terraform destroy`, because they are marked `prevent_destroy`. That protection lasts only while their blocks remain in the file. Remove a block and the next apply destroys the resource, unless you first ran `terraform state rm` on it.

After approving, apply with credentials for the owning AWS account and the region from the Console's command, then press "Test setup" in the Claude Console.